Moving a customer's Zoom SDK integration from an older version to the latest carries a risk of regressions, and a reusable process exists to keep that risk low. That process is written down in the anthropics/knowledge-work-plugins repository on GitHub, under the partner-built Zoom plugin for Claude. Its title is "SDK Upgrade Workflow (Changelog + RSS)", and the reference file holding it is `skills/general/references/sdk-upgrade-workflow.md`.